After editing a rule file, Tomás, a security engineer, finds that a check which passed an hour ago now fails with `policy/ or agentpolicy.yaml changed since 'make keys' copied it`.

He is working in the `openshell-policy/` demo of Anthropic's `claude-quickstarts` repository. There, `make keys` copies the demo's ceiling, the signed boundary that policies must be proved to fit inside, to `state/demo/` and signs it with a local key. `make check` then proves the `hello` profile inside that ceiling, which needs `openshell-prover` (it comes with OpenShell) on PATH. The make targets read the copy under `state/demo/`, so his edit made it stale. Similarly, `agentpolicy check` or the dispatcher reports a ceiling as `not signed` or changed since signing when `policy/` changed. The fix copies and signs again:

```
make keys && make check
```

In production, the policy owner re-signs.